Nadia, a DevOps engineer, was installing a Claude Code plugin on a new build machine when the clone failed with `The retry over SSH failed too`. She had verified her access and her git credentials already.

That message calls for two more checks. First, she confirms that the machine can reach `github.com`. Second, she looks at the plugin's entry in its marketplace, the catalog Claude Code installs plugins from, and confirms that both the repository and the `ref` named there exist. If either one is missing, she asks the marketplace's owner to fix the entry, and then she refreshes the catalog before retrying.

With those checks done, she runs the install from her shell again:

```shell
claude plugin install <plugin>@<marketplace>
```